**`/plugin install` versus `claude plugin install` with a bare plugin name**

Claude Code looks plugins up in its local copies of marketplace catalogs, and the two install commands treat those copies differently when you give only `name`, without `@marketplace`. The in-session `/plugin install` refreshes only marketplaces that have auto-update on, and only after the lookup misses. The shell command `claude plugin install` refreshes nothing and reads the cached catalogs as they are.